Some facts about a codebase are not obvious, and developers' comments and decisions can reveal them. Systems that learn from those comments and decisions capture institutional knowledge, with the intended effect that security assessments grow more intelligent over time. Bence Nagy, Staff Engineer at the cybersecurity company Semgrep, described such systems in Anthropic's case study. They were the organizational memory features that Semgrep was then developing to improve contextual security.